**Comparison: two map-reading skills for Microsoft Clarity**

Among the 17 advanced Agent Skills for Microsoft Clarity (MSFT) insights that ship in Clarity Insights Skills - Automations.app, a plugin listed on the Claude marketplace, two deal with interpreting Clarity maps. According to the plugin's listing, they read different maps and address different questions.

| | `clarity-element-area-disambiguation` | `clarity-conversion-map-contract` |
|---|---|---|
| What it interprets | Element-based click maps versus area maps | E-commerce conversion maps and clicked-area outcome associations |
| Topics or methods named | Tap-target hierarchy, nonlink clicks, overlapping components, competing CTAs (calls to action) | Exact displayed definitions, separate revenue denominators, guardrails against causal claims |

The first skill is about the difference between two kinds of click view. `clarity-element-area-disambiguation` sets the element-based click map against the area map, and it applies that comparison to the hierarchy of tap targets, to clicks on things that are not links, to components that overlap and to calls to action that compete with one another.

The second skill moves from clicks to outcomes. `clarity-conversion-map-contract` looks at how clicked areas are associated with outcomes on e-commerce conversion maps. It keeps to the definitions exactly as they are displayed and holds revenue denominators separate. It also carries guardrails against causal claims, so a link between a clicked area and an outcome is handled as an association.

A question about overlapping components or rival CTAs fits the first skill. A question about what a conversion map shows for clicked areas and outcomes fits the second.